The default assumptions behind the connect token replacement commands for a Claude Enterprise MCP tunnel hold unless a step says otherwise. Helm commands use the file `values.yaml` and the name `mcp-tunnel`. Docker Compose commands run in the install's deployment directory. An install that has another install name uses that name in place of `mcp-tunnel` in each of its steps and commands, including the ones on linked pages.